**Getting a tool's data into a widget at startup**

To display the JSON that a tool returned, a contact-picker widget in an MCP app reads it out of the result's text with `JSON.parse(content[0].text)`. That line sits in a handler that is passed `{ content }`, and the handler has to be in place first, ahead of the connection to the host. The `build-mcp-app` skill (plugin `mcp-server-dev`) therefore orders things as create the instance, set `app.ontoolresult`, and only afterwards call `await app.connect()` on the `App` object from `@modelcontextprotocol/ext-apps`.

```js
const app = new App({ name: "ContactPicker", version: "1.0.0" }, {});
app.ontoolresult = ({ content }) => {
  render(JSON.parse(content[0].text));
};
await app.connect();
```